An ID like `skill_01AbCdEfGhIjKlMnOpQrStUv` is generated rather than a short name, and it points to a Skill visible only within one workspace. Such a Skill reached the Claude Platform by upload through the Skills API, which also manages it afterward. This is a custom Agent Skill, marked `custom` in the `type` field. A Python SDK `container` value, used together with the code execution tool:

```python
container={
    "skills": [
        {
            "type": "custom",
            "skill_id": "skill_01AbCdEfGhIjKlMnOpQrStUv",
            "version": "latest",
        }
    ]
}
```